Consider a coding agent on Foundry that needs an Opus model and wants to decide for itself when its history gets summarized. The Messages API beta for that is on-demand compaction. With Claude Opus 4.8, Claude Opus 5 or Claude Opus 5.5, either hosting works, because both Microsoft Foundry (hosted on Azure) and Microsoft Foundry (hosted on Anthropic) list them. Choosing Claude Opus 4.6, Claude Opus 4.7 or Claude Opus 5.6 narrows the Foundry options to the Anthropic-hosted offering.